**Q: I assumed that `GET /v1/user_profiles/eligibility_lists/{eligibility_list_id}` in the Claude API is the call for downloading an eligibility list's file. Do I have the right path?**

Not quite. That path belongs to Get Eligibility List, which reads one version of an eligibility list. The file has its own endpoint in the beta User Profiles area, Download Eligibility List, whose path ends in `/content`:

```
GET /v1/user_profiles/eligibility_lists/{eligibility_list_id}/content
```

Each call downloads the file of one version, the one whose ID fills `{eligibility_list_id}`. As with Get Eligibility List, only platforms that Anthropic has approved for this can call it.